**Putting an existing Claude chat in the right project**

A chat begun outside any project can be relocated later, and one filed in the wrong project can be moved to another or taken out. Each of these changes starts at the dropdown arrow beside the chat's name. For a standalone chat, pick "Add to project," then find the destination by browsing or searching in the "Move chat" modal and click it.